Choosing a model for an agent that controls your application's browser? In the Opus line, support starts at Claude Opus 4.8; in the Sonnet line, it starts at Sonnet 5. Haiku 5.5 qualifies as well, and so do Fable and Mythos models. These are the models that run the Claude API's browser use tool (`browser_toolset_20260801`). An agent built on Managed Agents can't use that tool, since it isn't offered there.